An error page on your own site is the destination for callbacks that fail verification in sign-up from a connector (signing in with Claude, a beta service). Use it when the `state` returned from your sign-in request to `auth.claude.com` matches neither a saved authorization request from Claude nor a flow that your product started. Use it also when the callback's `iss` is absent or has the wrong value. In these cases the browser must not be sent to Claude's `redirect_uri`.